**Brain, hands and session compared: architecture and build-kit files**

The launch-your-agent skill (repository anthropics/launch-your-agent) attributes to Anthropic's engineering blog a three-part description of Claude Managed Agents: brain, hands and session. The skill lays its own constructs over those parts one-to-one. Its build kit is the founder's editable set of files, and its cards are the panels on the overview page `agent-overview.html`.

| Part | What it is | Build-kit file | Cards |
|---|---|---|---|
| Brain | The model plus the harness: system prompt, decision logic, tool routing | `agent.json` | Agent, Tools, Skills |
| Hands | The sandboxed execution environment | `environment.json` | Environment |
| Session | The persistent event log of everything that happened | `LAUNCH.md` / `deployment.json` | Deployment |

The hands are settled by two kinds of decision, packages and networking, and at launch the environment is created with `POST /v1/environments`. The session corresponds to each run, and the open question is who starts it: the founder, a cron schedule or the founder's app. A session is created with `POST /v1/sessions`. The skill uses one for on-demand runs and also for every eval run, and it records the IDs in `IDS.env`.

A fourth element falls outside the table. In the skill's account, the Outcome grader is what Claude Managed Agents adds on top of brain, hands and session. An Outcome is the definition of what "done" looks like. Because the grader is a separate element, the build kit keeps `outcome.md` and `evals/` as first-class files instead of treating their contents as prompt text.